# What calling a subagent as a tool leaves unsolved

In Anthropic's single-agent-loop-kit, a subagent that earns its own context is not folded into the main agent. Step 4 of the kit's skill instead puts it behind a tool: the main agent calls it with one brief, gets back a structured result, and stays in charge of the conversation. The skill calls this a safe early step because the subagent needs no rewrite. It also lists four problems under the heading "What this does not fix".

The first concerns upkeep. A subagent reached through a tool still has a prompt of its own, an owner of its own and evals of its own.

The other three apply to the calls themselves. Every call still hands back a summary, and summaries lose detail. Every call is also a nested model loop, a second loop running inside the main agent's, and this adds latency. Finally, the structured result tends to be bigger than the summary it replaces. It carries the conclusion, the data behind it, the actions taken, and the confidence or caveats, and the main agent reads all of it. The skill says the result is "usually larger", so the growth is typical and not guaranteed.

The skill does not ask for these four problems to be solved in step 4. It says to write them in `PLAN.md` so that they come up again later, and it offers the next model upgrade as one example of when to revisit them.